A site reliability engineer for a podcast-transcription service writes her automation as shell scripts with cURL. She needs to register the company's Amazon S3 bucket for Claude's safety data and wants to know which headers to send, since no SDK will add them.

These are Admin API requests for customer-owned storage, part of Enterprise Frontier Safeguards (EFS, in beta). Each request sends a version header, a beta header, and an access token in the `authorization: Bearer` header. In a script, the cURL options can be kept together and reused:

```bash
headers=(
  -H "anthropic-version: 2026-10-21"
  -H "anthropic-beta: efs-2026-10-01"
  -H "authorization: Bearer $ANTHROPIC_AUTH_TOKEN"
)
```

Here `$ANTHROPIC_AUTH_TOKEN` holds an access token with the `org:admin` scope, belonging to an account with the admin role. The token is short-lived, so she gets a new one when a request returns a 401 error.